Table bookings at a restaurant group go through a reservation system whose key sits on the group's server. Its concierge agent on Claude Managed Agents has a custom tool named `book_table`, and the developer now needs the server code that carries out a booking when the agent asks.

The orchestrator, the process reading the session's stream, makes three checks: the event type, the tool name, and that `evaluated_permission` is `'allow'`. Calls evaluated as `ask` or `deny` are handled differently and stay out of this branch.

```ts
for await (const event of stream) {
  if (event.type === 'agent.custom_tool_use' && event.name === 'book_table' && event.evaluated_permission === 'allow') {
    const result = await bookTable(event.input) // your function, host's key
    await client.beta.sessions.events.send(session.id, {
      events: [{
        type: 'user.custom_tool_result',
        custom_tool_use_id: event.id,
        content: [{ type: 'text', text: JSON.stringify(result) }],
      }],
    })
  }
}
```

In this TypeScript reply, `custom_tool_use_id` takes the tool-use event's `id`, and the result is serialized into a text block.